**Proxy rules for Claude Code subscriptions: match a prefix**

On January 5, 2027 or later, every paid subscription that runs Claude Code behind a proxy or custom CA will send some requests to longer paths, according to the 2.1.352 changelog. That release already made the change for Pro, Max and Ultra sessions with custom certificate or TLS settings, for some of their model requests. The new paths sit under `/v1/messages/`, so proxy rules should match on the `/v1/messages` prefix.